**My session has finished and I wasn't streaming it. How can I find out which threads were advisor consultations, using Python?**

The event log has what you need. In Claude Managed Agents (beta header `managed-agents-2026-04-01`), every consultation of the advisor, the stronger model in the agent's roster, begins with a `session.thread_created` event whose `agent_name` is `anthropic.advisor`. List the session's events, keep those, and collect their `session_thread_id` values:

```python
BETAS = ["managed-agents-2026-04-01"]
advisor_thread_ids = [
    ev.session_thread_id
    for ev in client.beta.sessions.events.list(session.id, limit=1000, betas=BETAS)
    if ev.type == "session.thread_created" and ev.agent_name == "anthropic.advisor"
]
```

Each consultation gets a new thread, so the list holds one id per consultation. Searching for `agent.tool_use` events won't find them, since a consultation isn't reported that way.